Receiving events while Claude is still writing, instead of waiting for a whole reply, is the job of `create_stream()` in the Anthropic Rust SDK. A chat tool that shows those events live and later stores the finished reply can have the SDK put the message together. The developer inserts `accumulate()` ahead of `.await`, then asks the stream for `final_message()`. The SDK is in beta, so minor releases before 1.0 can include breaking changes.

```rust
let stream = client.messages().create_stream(params).accumulate().await?;
let message = stream.final_message().await?;
println!("{}", message.text());
```